**Can I make Claude Code stop writing files outside my project, whatever permission mode I'm in?**

Claude Code 2.1.314 (October 30, 2026) added a setting for this, `permissions.blockWritesOutsideWorkingDirectories`. It makes three tools refuse any path that lies outside the working directories: Write, Edit and NotebookEdit. The refusal applies in every permission mode, so switching a session to a different mode does not let those tools write outside the working directories. The release note names only those three file tools. To confirm that your installation is 2.1.314 or later, run:

```
claude --version
```